"How legal teams put Claude to work," an Anthropic webinar, is framed as a session that zooms out from day-to-day use. It looks at where AI adoption in legal work sticks and where it stalls, and at what distinguishes teams getting real leverage from teams that are still piloting. Examples drawn from firms and in-house teams are part of what it promises.